The review-issue command in anthropics/claude-cookbooks gives two outcomes for a cookbook proposal filed as a GitHub issue. If the proposal is promising, Claude's draft expresses interest and asks clarifying questions if needed. If it is not a fit, the draft politely explains why and redirects to appropriate resources. The command's example redirect reads: "While [topic] is interesting, we focus on showcasing Claude's native API capabilities. We'd encourage you to think about what specific Claude features you want to demonstrate rather than translating patterns from external frameworks."